An SDR manager plans to forward Claude's findings on one rep to her boss, who will want to check them. The roi-attribution skill in Common Room's partner-built plugin fixes the layout of such a report.

It opens with a `Definition: …` line naming the agreed definitions. A headline follows, for example: "4 of 25 accounts the rep sequenced in September opened New Business opps afterwards ($130k open pipeline)." Next is a table with one row per opportunity: opp, domain, created, stage, amount, label, first touch (rep, action, date) and days from first touch to opp.

A coverage note comes after the table. It states the attribution path used, the slice and what it excludes, the actions counted (successful only), $0 amounts, bulk-created opportunities and test records. It also lists domain caveats: multiple domains per company, subsidiaries, job changers and unmatched rows.